**Four wrong assumptions about linked cloud accounts**

Anthropic's Verification Portal links an AWS account, a Google Cloud project or an Azure subscription to an Anthropic organization. During setup, an admin of the cloud account grants Anthropic verification access. Each belief below sounds reasonable and is incorrect.

*"Our app is free, so it isn't customer use."* Price plays no part in the definition. When the portal asks what the account is for, **Customer use** means a product or service that people outside your business use. A free product qualifies, and so does one whose end users have no way to prompt the model. The other answer, **Internal use**, describes assistants, coding help or data analysis for you or your team.

*"If my project ID isn't listed, the link failed."* A Google Cloud project goes into the portal by project ID and is listed afterward by project number. Search the list of linked accounts for the number.

*"Removing Anthropic's access breaks the link."* The link survives. After you take away the verification access in your cloud, the account remains linked in the portal. What you lose, on an AWS account or a Google Cloud project, is the ability to refresh the linked account, and it returns only when you grant the access again.

*"An admin can unlink the account or move it."* You can't do either one yourself. To unlink an account, or to transfer it to a different Anthropic organization, contact your Anthropic account team or Anthropic support. For that reason, check which organization you're signed in to before you start linking. Its name appears at the bottom of the portal's sidebar.